Helper agents in a wedding planning app are named by a simple scheme, vendor plus role, and one of them ended up as `anthropic.advisor`. After the developer lets the coordinator consult a second model mid-turn, the configuration is rejected with a 400.

The name is the cause. In Claude Managed Agents (beta), the advisor is the model that the session's primary thread can consult for strategic guidance, enabled in the `multiagent` block:

```python
"advisor": {"type": "enabled", "model": "claude-opus-5-6"}
```

An enabled advisor reserves the name `anthropic.advisor`, and listing an agent literally named `anthropic.advisor` is then a 400. The platform uses that name itself: each consultation runs as a platform-spawned thread called `anthropic.advisor`, and the name appears on that thread's events. Renaming the helper to something else, such as `budget-helper`, removes the clash and leaves the advisor enabled.